**Keeping a key pressed for a period of time**

Some keyboard input needs a key to stay down for a while before it comes back up. The Claude Messages API browser toolset covers this for single keys and for chords, which join modifiers and a key with "+". No separate notation exists for it, since the key names and chord syntax match those of the `key` action. The hold followed by release is requested through `BrowserHoldKeyToolUseBlock`, whose `name` is `"hold_key"`.